`operator-guide.md` is the file to hand to Claude when you want assistance with a self-hosted Claude Managed Agents deployment. Once Claude has read it, Claude can help you configure your server, run it, and write code that connects to it. Take the file from the release's archive, where it serves as the operator guide for that version of the server software.